**What inputs does the Claude API call for a service account's workspace membership need in its URL?**

Two IDs, both strings, and both placed in the path. The Get Service Account Workspace Member endpoint of the Claude API (beta organization API) has this shape:

```
GET /v1/organizations/workspaces/{workspace_id}/service_accounts/{service_account_id}
```

- `workspace_id` is the ID of the workspace that you are asking about.
- `service_account_id` is the ID of the service account whose membership you want.

The workspace comes first in the URL and the service account comes last. Authenticate the request with an OAuth access token that has the `org:admin` scope, since this endpoint does not accept Admin API keys.